`nonce` is one of three values that your back end generates at random on every click in Sign in with Claude (beta, Claude Platform); `state` and the PKCE (Proof Key for Code Exchange) code verifier are the others. All three are new for each sign-in and stored with the user's browser session. They come back into play in order: `state` is checked at the callback in Step 2, the verifier is sent with the code exchange in Step 3, and `nonce` is checked while validating the ID token in Step 4.